`CLAUDE.md` files are the basis of Structured Context Management, one of the best practices Brex developed for Claude Code, Anthropic's agentic coding solution. As of Anthropic's October 2025 article, each major directory in Brex's monorepo had its own `CLAUDE.md` file containing domain-specific context. With these files, new engineers can understand matters like Mastercard integration details or banking regulations without relying on tribal knowledge.